Finding a doc a teammate shared, reopening a tracker built earlier, or beginning from a template all lead to the same place in Claude. That place is the artifacts tab, which gives access to the user's own artifacts and the ones shared with them. An artifact is a piece of work such as a doc, deck, or dashboard that can be created and shared from a Claude chat.